**Q: Got my first signed cURL call back from `bedrock-runtime.us-west-2.amazonaws.com` with `us.anthropic.claude-opus-5-6`. Exciting! Before I loop it over a few thousand prompts, how do I find out what that'll run me?**

Check AWS's Amazon Bedrock pricing page: https://aws.amazon.com/bedrock/pricing/.

Your request went to `bedrock-runtime`, the Amazon Bedrock endpoint that serves Claude through the `InvokeModel` and `Converse` APIs, and that AWS page is a reference for what Claude costs there. Read it before you start the loop. If you want more than one reference, AWS also has the Bedrock pricing guide at https://docs.aws.amazon.com/bedrock/latest/userguide/bedrock-pricing.html, and Anthropic covers its side under "Cloud platform pricing" in the Claude Platform documentation.